**The `claudeMdExcludes` setting in Claude Code**

`claudeMdExcludes` tells Claude Code to skip specific CLAUDE.md files, the markdown files that give Claude persistent instructions. Each entry is a path or a glob pattern. The setting is useful in large monorepos, where CLAUDE.md files in ancestor directories may hold instructions that have nothing to do with the work at hand. It has one limit: a managed CLAUDE.md, the file an organization deploys for all users on a machine, cannot be excluded this way.